**Our deploy left the `anthropic-version` variable blank, and calls to the Access Transparency transparency log started failing. Isn't the API key enough?**

No. An empty `anthropic-version` value returns `400`, and so does a value that is not an available version. Each request under `https://api.anthropic.com/v1/compliance/transparency_log/` carries two headers, as every Compliance API request does: your Compliance Access Key in `x-api-key`, plus `anthropic-version`.

```bash
curl --fail-with-body -sS \
  "https://api.anthropic.com/v1/compliance/transparency_log/keys" \
  -H "x-api-key: $ANTHROPIC_COMPLIANCE_ACCESS_KEY" \
  -H "anthropic-version: 2026-10-21"
```

If `400` persists once the header is fixed, confirm that the Compliance API is enabled for your organization, since a disabled Compliance API produces the same status. The transparency log is in beta, so endpoints and response shapes can change.